A junior developer preparing a renewal-alert deployment reads through the config and sees an instruction to put a block of legal header text at the top of the output. He can't judge whether the wording is right and doesn't know who should approve it.

The instruction belongs to the Renewal Watcher template in Anthropic's anthropics/claude-for-legal repository. Its `agent.yaml` contains a section called the headless append, which instructs the agent to prepend the work-product header from the team's playbook. The header language therefore comes from his own team's playbook. The README names the approver and the timing: verify the header language with the team's GC, the general counsel, before turning this on. His next step is to take the header wording from the playbook to the general counsel and wait for confirmation before enabling it.